Claude Code for GitLab CI/CD (currently in beta) uses event-driven orchestration. GitLab listens for the triggers that the team has chosen, for example a comment that mentions `@claude` in an issue, a merge request (MR) or a review thread. The job then collects context from the thread and from the repository, builds prompts from that input, and runs Claude Code.